**Q: I have an older Mac on macOS 13. I heard computer use in Claude Code won't work on it anymore. Is that so?**

You heard correctly. Claude Code 2.1.339 changed computer use on macOS to require macOS 14 or later, so a Mac running macOS 13 doesn't meet the requirement.

A second restriction came with that change, and it matters even on a Mac that runs a supported version. Computer use in Claude Code now refuses apps that appear on the denied apps list of the Claude desktop app.